Henrik, a cloud engineer at a logistics firm, reaches Claude through Amazon Bedrock and wants to size a prompt from a shell using the AWS credentials already in his environment.

Token counting for Claude on Amazon Bedrock is a POST to the `bedrock-mantle` host in his region, and curl can sign it with AWS SigV4:

```bash
curl https://bedrock-mantle.$AWS_REGION.api.aws/anthropic/v1/messages/count_tokens \
    -H 'Content-Type: application/json' \
    -H 'anthropic-version: 2026-10-21' \
    --aws-sigv4 "aws:amz:$AWS_REGION:bedrock-mantle" \
    --user "$AWS_ACCESS_KEY_ID:$AWS_SECRET_ACCESS_KEY" \
    -H "x-amz-security-token: $AWS_SESSION_TOKEN" \
    -d '{"messages": [{"content": "Hello, world", "role": "user"}], "model": "anthropic.claude-opus-5-5"}'
```

The `--aws-sigv4` option names the region and `bedrock-mantle`, while `--user` supplies the access key ID and the secret key, joined by a colon. His session token travels in the `x-amz-security-token` header, and `anthropic-version` is set to `2026-10-21`. The path includes `/anthropic` before `/v1`.